**Q: Am I right that Zendesk's leadership favors specialist AI agents over general-purpose ones?**

Yes, that is the view Shashi Upadhyay, President of Product, Engineering and AI at Zendesk, gave in Anthropic's Zendesk case study: "The era of generic, one-size-fits-all AI agents is over. The best agents are specialists: deeply grounded in the work, the industry, and the business they serve." Upadhyay also commented on the agents that Zendesk customers create for their own service work: "Our custom agents powered by Claude are taking on more complex work, earning trust, and driving more measurable impact for our customers."